**I have a long set of instructions for one occasional task. Should that go in `.claude/rules/` in Claude Code?**

A skill is the better fit. Rules, the markdown instruction files in `.claude/rules/`, load into context either every session or when matching files are opened. Neither trigger lines up with "only when I'm doing this particular task," so an unscoped rule would occupy context even in sessions where the task never comes up.

Skills load differently: only when you invoke them, or when Claude determines they're relevant to your prompt. Put task-specific instructions that don't need to be in context all the time into a skill, and keep rules for guidance that should always apply or that is tied to certain files.